How does an agent in a self-hosted Claude Managed Agents sandbox (beta) know where its memories are? The session's system prompt describes the directory, which matches the one cloud sessions use, such as `/mnt/memory/user-preferences/` for a store named "User Preferences". Your worker fills it by downloading the store, lets the ordinary file tools work there, and syncs after tool calls. At the end it performs a final sync and deletes the directories it made. This per-store location is the `mount_path` (Java and PHP `mountPath`, C# and Go `MountPath`).